While scripting client review slides, a junior consultant is about to type a dot character in front of every list item so that the lines look like bullets. The ppt-template-creator skill in Anthropic's anthropics/financial-services repository rules this out for the skills that it generates. Its "No manual bullets" rule says to use python-pptx's `paragraph.level` for hierarchy, because the template's slide master handles the formatting. The consultant writes plain text and sets a level instead, with 0 for a header and 1 for a bullet. Given a text frame `tf` and a list `content` of `(text, level)` pairs whose first item fills the frame's first paragraph, the remaining lines are added like this:

```python
for text, level in content[1:]:
    p = tf.add_paragraph()
    p.text = text
    p.level = level
```